On Monday morning, an operations lead called Rosa is asked where the weekly write-up from a colleague's Research Desk build ends up. The desk is the Claude Managed Agents workshop sample in anthropics/cwc-workshops, and she has never opened it.

The weekly memo prompt, `research-desk/prompts/memo_task.md`, tells the agent to write the memo to two places:

```
/mnt/session/outputs/weekly-memo.md
/memos/<today>-weekly.md
```

The first path is the session's output file. The second is in the desk memory, the shared memory store that the desk keeps, and `<today>` puts the date in the file name. The prompt says "both", so neither copy replaces the other.

Rosa can also read the memo without opening a file. Step 5 of the prompt states, "Your final reply is the memo itself," which makes the agent's last message the memo's text.